**Q: Claude Desktop readiness check on Ubuntu. Run it as root, right?**

No, run it without `sudo`. Open a terminal, change to the folder that holds the downloaded file, and enter:

```bash
chmod +x cowork-readiness-check && ./cowork-readiness-check
```

A ready device prints `Result: SUPPORTED`, which means it can run the virtual machine that Claude Desktop uses for tasks. Download the build that matches your CPU, since Linux x64 and Linux arm64 are separate files. Claude Desktop on Linux is in beta and requires Ubuntu 22.04 or later, or Debian 12 or later. The check verifies the CPU architecture, the required packages and device access, but it doesn't verify the distribution or its version, so confirm that yourself.